**Q: I'm the engineer building an eval of our Claude assistant, but the product lead is the one who will make ship decisions from it. The judge's rubric reads fine to me. Freeze it?**

**A:** Not yet. First put graded examples in front of your product lead: actual outputs from the app alongside the grades the model judge gave them. Whoever relies on the eval should always see such examples before the rubric (the scoring instructions given to the LLM grader) is locked in. This step guards against over-trusting the judge. LLM graders are usually reasonable, but they can be gamed and can fixate on surface features, and a well-worded rubric does not show whether that is happening.